The AI suggestions that Henrik receives for his library-booking tool keep assuming a large team and an open calendar. He leads two people, works on a fixed stack and has a release date. His background note only describes the product.

Claude Academy's "AI Fluency for builders" course lists what a builder brief, its reusable context document for AI, should cover:

- what is being built and who it is for
- the builder's role and what they own
- constraints: team size, stack, timelines and non-negotiables
- where the builder wants AI involved, and where they don't

Henrik's note handles part of the first item only. When he drafts the brief with Claude or any AI assistant, he should add his users, his role, the two-person team, the stack, the release date, his non-negotiables, and the areas where he wants AI in or out.